ScriptSense, Jumpcut's Claude-powered script analysis tool, targets a bottleneck described in Anthropic's case study. Each year hundreds of thousands of screenplays compete for the attention of creative executives, agents, managers and talent, yet a meticulous analysis of one script takes hours. Many decision makers respond by reading projects from established writers first. As a result, most scripts go unread, and novel ideas from new writers are less likely to be produced.